**If-None-Exist and conditional create in the fhir-developer skill**

If-None-Exist is the header that the fhir-developer skill in Anthropic's Claude for Healthcare plugin describes for conditional create in a FHIR API. The client supplies a search criterion in the header:

```
If-None-Exist: identifier=http://mrn|12345
```

The outcome depends on that search. When a match exists, the server returns the existing resource with status 200. When nothing matches, it creates a new resource and responds with 201.